**Printing reasoning, tool names and the result in Python**

To show only Claude's reasoning, the tools it calls and the final result, a Python Claude Agent SDK script tests each message inside the `async for` loop over `query`. Reasoning is found with `hasattr(block, "text")` and tool calls with `hasattr(block, "name")`, both applied to blocks in `message.content` once the message proves to be an `AssistantMessage`. The closing value is `message.subtype`, read from a `ResultMessage`.

```python
if isinstance(message, AssistantMessage):
    for block in message.content:
        if hasattr(block, "text"):
            print(block.text)  # Claude's reasoning
        elif hasattr(block, "name"):
            print(f"Tool: {block.name}")  # Tool being called
elif isinstance(message, ResultMessage):
    print(f"Done: {message.subtype}")  # Final result
```